**`compaction` blocks and the messages that must survive them**

A `compaction` block comes from compaction at a token threshold in the Claude Messages API, and the messages ahead of it can normally be discarded. Async tools, whose calls can keep running across requests, add one condition. If any async call was still running at the block, the earlier messages have to stay, because the call needs them in order to accept results. Delivering the call's last result doesn't lift the requirement: the developer keeps those messages after the call ends as well.